**400 and 200 responses to late tool answers**

Status codes 400 and 200 both need care when you answer tool calls from a workflow run's thread in Claude Managed Agents (beta). After the server archives the thread, a tool result for one of its calls has no effect and can return 400. On a 400, look up the call's thread in the thread list; a status of `terminated` means the result was late and should be dropped. A late tool confirmation returns 200, and that success code is no evidence that the tool ran.